**The Crossbeam plugin's tools, compared by leading verb**

The Crossbeam plugin for Claude lists 16 tools on its marketplace page at claude.com. Each tool name begins with a verb, and sorting by that verb produces five groups of very different sizes.

| Leading verb | Number of tools |
|---|---|
| get | 8 |
| find | 5 |
| invite | 1 |
| open | 1 |
| search | 1 |

Half of the set starts with "get." Five of those eight names end in the word "context": `get_account_context`, `get_list_context`, `get_partner_context`, `get_partner_opportunity_context` and `get_partner_overlaps_shared_context`. The other three are `get_ecosystem_activity`, `get_partner_suggestions` and `get_partner_wishlist`.

The "find" group is the second largest. Two of its names contain "overlapping": `find_overlapping_accounts_and_leads` and `find_overlapping_partners`. Two begin with "find_partner": `find_partner_recommendations` and `find_partner_shared_contacts`. The fifth is `find_new_accounts`.

Each remaining verb appears once. The "invite" tool is `invite_wishlist_companies`, the "open" tool is `open_wishlist_invite_picker`, and the "search" tool is `search_crossbeam_knowledge`.

Grouping by verb separates some names that share a subject. The word "wishlist" occurs in three tools spread across three verbs: `get_partner_wishlist`, `invite_wishlist_companies` and `open_wishlist_invite_picker`. Two other names are close in wording but belong to different groups, since `find_partner_recommendations` is a "find" tool and `get_partner_suggestions` is a "get" tool.